**Decision guide: splitting, moving or restarting a Claude Code session**

Several Claude Code commands change where work runs or which conversation you are in. Start from what you need.

**Do you need your terminal back while the session continues?**
Use `/background`. It detaches the entire session, which keeps running as a background agent.

**Do you want a second copy of the conversation?**
Choose by purpose. `/branch` branches the current conversation so you can try a different direction. `/fork` copies the conversation into a new background session.

**Is the change large and spread across the codebase?**
Use `/batch`. It decomposes the change into independent units, and every unit runs in a worktree of its own.

**Do you only want to see what is running?**
Run `/tasks`. It lists the background work of the current session. Subagents, which Claude delegates side tasks to, remain on that list after they have finished.

**Is the work moving between machines?**
The direction decides the command. When the session is in the cloud and you want it in the terminal in front of you, run `/teleport`. When the session is local and you want to carry on from another device, run `/remote-control`.

**Are you changing tasks?**
For a new task, `/clear` starts fresh and keeps project memory. For an old one, `/resume` returns you to an earlier conversation.